**Workspace rate limit of 0 on a fallback model**

A workspace rate limit of 0 that blocks a fallback model ends server-side fallback for that request. Server-side fallback is the Claude API beta that retries a refused request on another model. When the zero limit blocks the model due to run, the response is the previous model's refusal and no later entry in `fallbacks` gets an attempt. `stop_details.recommended_model` is `null` here, unlike the case of a fallback model that is rate limited or overloaded, where the field names that model.